A QA analyst is building a Claude Code plugin that offers only a couple of slash commands. He has two questions: whether he must create empty folders for everything else, and whether a file called `Run_Tests.md` is acceptable. The critical rules of the plugin-structure skill, part of Anthropic's plugin-dev plugin, answer both. Components are optional, and the skill says to create directories only for components the plugin actually uses. His plugin therefore needs `.claude-plugin/plugin.json` and `commands/`, and he can leave out `agents/`, `skills/` and `hooks/`. On naming, the rule is kebab-case for all directory and file names, which means lowercase words joined by hyphens. His file should become `run-tests.md`, in the same style as the skill's examples `code-reviewer.md` and `api-testing/`.